**How `blockedMarketplaces` matches sources**

`blockedMarketplaces` is the administrator-written blocklist for Claude Code plugin marketplaces, and its entries are marketplace sources. A `github` entry blocks the matching repository and also a `git` URL to that same repository. A `git` entry blocks its match along with other spellings of the same github.com repository. A `url` entry blocks the same URL, and `file` and `directory` entries block the same path.

```json
{ "source": "github", "repo": "owner/repo" }
```